**How to prepare a Python or TypeScript project for Claude in Microsoft Foundry**

Claude in Microsoft Foundry serves Claude models through Azure-native endpoints and authentication. You may call it over plain HTTP, but these steps set up Anthropic's client SDKs.

**Step 1: Confirm your Azure access.** Check that your Azure subscription is active and that you can open the Foundry portal at https://ai.azure.com/. You also need an Azure role-based access control (RBAC) role, for example Cognitive Services User or Foundry User, for the Foundry resource that you create.

**Step 2: Install the SDK.** A Python project needs no Foundry-specific package, because the standard one covers it:

```bash
pip install -U "anthropic"
```

TypeScript differs, since Foundry support ships as a package of its own:

```bash
npm install @anthropic-ai/foundry-sdk
```

**Step 3: Add the Azure Identity library if you will authenticate with Microsoft Entra ID.** The Python command is:

```bash
pip install azure-identity
```

In TypeScript the equivalent is:

```bash
npm install @azure/identity
```

**Step 4: Decide whether you want the Azure CLI.** This tool is an optional prerequisite. Its role here is to obtain Microsoft Entra ID tokens from the command line:

```bash
az account get-access-token
```

Once these steps are done, the project has the packages for calling Claude in Foundry, where features such as the 1M-token context window are available. The calls themselves go to a deployment, which is a model instance that you create inside your Foundry resource.